**How a synced skill differs from a local skill**

A synced skill in Claude Code is one downloaded from the user's claude.ai account. It isn't read from a file that the user wrote on the machine where the session runs. Because of that origin, Claude Code applies rules to synced skills that don't apply to skills stored in the local skills locations, such as `~/.claude/skills/` or a project's `.claude/skills/`. One such rule, on v2.1.228 or later, sanitizes the display text the skill supplies, for example by removing control characters from its description.